**Q: My team wants me to call Claude through our AWS account from a Python script. Which package do I install, and how do I connect?**

Install boto3:

```
pip install boto3
```

Then create a client for the Bedrock runtime service, which is what sends your requests to Claude on Amazon Bedrock:

```python
import boto3

client = boto3.client("bedrock-runtime", region_name="us-west-2")
```

The first argument, `"bedrock-runtime"`, names the service, and `region_name` sets the AWS region you connect to. Two things can trip you up here. The client signs every request with your AWS credentials, so set those up first (for example with the AWS CLI and `aws configure`) or the first request stops with `NoCredentialsError`. Also, not every model is available in every region, so the region you choose can affect whether a plain model ID works.